**How Claude Desktop reaches a connector's server**

Claude Desktop connects to the Model Context Protocol (MCP) server of a Claude for Government connector directly from each member's device. As a result, the server must be reachable from those devices. If the server uses OAuth, its sign-in provider must be reachable from them as well. Administrators do not need to ask Anthropic to allow either address.